**Is there a Claude plugin for working with Qodo coding rules, and what comes in it?**

Yes. Qodo Standards is a plugin in the Claude marketplace, and its listing describes it as "Optional Qodo rules discovery and standards administration workflows." It appears under two categories, Engineering and Code. The plugin includes two skills. The first, `qodo-get-rules`, retrieves and applies the Qodo coding rules that are relevant to implementation, planning, refactoring or code review. The second, `qodo-manage-standards`, handles administration: it discovers, configures and manages Qodo Review Standards using managed tools through MCP or the CLI. The listing offers an "Add to Claude" button, which opens in a new tab.